**We already pay a cloud vendor. Can Claude Code bill through them?**

*Our finance and security teams have everything set up around one cloud account and want Claude Code to fall under it. Which option is that?*

Pick the API provider that matches your cloud, and Claude Code inherits that cloud's existing compliance controls and billing. On AWS, the provider is Amazon Bedrock. On GCP, it is Google Cloud's Agent Platform. On Azure, it is Microsoft Foundry. Keep in mind that the provider also affects authentication and feature availability: a few Claude Code features, such as Code Review and Remote Control, require a Claude subscription, which these three cloud providers don't replace.